**Claude just called `read_page` with `{"filter": "interactive"}`. What kind of answer does it expect from my code?**

Answer with text in which every element carries a reference. `read_page` is one of the member tools (individual actions) of the browser use tool, `browser_toolset_20260801`, on the Claude API. The text in your `tool_result` looks like this:

```text
link "Documentation" [ref_1]
link "Getting started" [ref_2]
textbox "Search docs" [ref_3]
button "Search" [ref_4]
link "Pricing" [ref_5]
```

The bracketed labels are the references, and Claude can act on them directly. In its next turn, a supported model such as claude-opus-5-6 can click `ref_2` to open the getting-started page, with no need to locate that link in a screenshot first.